Windsor.ai for Paid Media is a plugin listed in the Claude marketplace on claude.com. It lets a user create, manage and report on ad campaigns from one chat. Six advertising platforms are covered: Google Ads, Meta Ads (Facebook and Instagram), TikTok Ads, LinkedIn Ads, Microsoft Ads (Bing) and Amazon Ads. Its listing describes the scope as PPC (pay-per-click) and paid social advertising.